Every request from a recipe scaling app begins with four pages of kitchen conversion rules. The Java developer sends them with `.system(rules)` and wants Claude to reuse that text across calls, but finds nowhere on a plain string to say so.

Prompt caching on the Claude API fits this need. It is switched on by a cache control marker, `CacheControlEphemeral`. In the Claude Java SDK the `.system(String)` overload can't carry that marker. The system prompt has to be a list of `TextBlockParam` blocks passed through `.systemOfTextBlockParams(...)`, with the marker attached to the block.

```java
import com.anthropic.models.messages.CacheControlEphemeral;
import com.anthropic.models.messages.MessageCreateParams;
import com.anthropic.models.messages.TextBlockParam;

MessageCreateParams params = MessageCreateParams.builder()
    .model("claude-opus-5-6")
    .maxTokens(16000L)
    .systemOfTextBlockParams(List.of(
        TextBlockParam.builder()
            .text(rules)
            .cacheControl(CacheControlEphemeral.builder().build())
            .build()))
    .addUserMessage("Scale this banana bread recipe to 30 servings.")
    .build();
```